**Q: I remember the Claude Cookbook RAG example grading answers with Claude 3.5 Sonnet. Is that still the grader, and how does it decide?**

The Claude Cookbook's retrieval augmented generation (RAG) guide now names Claude Sonnet 5.5 as the grader for End-to-End Accuracy, the share of questions answered correctly. It uses an LLM-as-judge approach, in which a model does the marking: Claude Sonnet 5.5 decides whether each generated answer is correct based on the question and the ground truth answer.

Your memory matches the guide's recorded run, which used Claude 3.5 Sonnet as the judge and Claude 3 Haiku for generation. The reported improvement from 71% to 81% End-to-End Accuracy comes from that run, so expect different absolute values when you re-run the evaluation on current models.